**Q: I'm new to leading AI adoption at a biotech company. Does Anthropic recommend any overall sequence for rolling AI out in a regulated setting like ours?**

It does. Anthropic describes a three-step approach in its Enterprise AI Transformation Guide for Life Sciences: lay the foundation, launch a pilot, and scale impact. Organizations first set up strategy, stakeholder alignment, and governance. Teams then run carefully chosen pilots, and finally the successful pilots expand across the business. Anthropic says that it developed the approach working alongside its customers, calls it proven, and describes it as built for the realities of regulated science. The guide covers what matters at each of the three steps.